**Who restarted the dispatcher I scaled down?**

During preparation for a database restore on self-hosted Claude Managed Agents, you might stop something and find it running again, or make a change and see it reverted. A deployment tool such as Argo CD can do both through its automated sync. Disable that sync ahead of the restore. Finishing the restore alone isn't the signal to re-enable it: wait until the whole deployment is up and the tool's source agrees with the deployed state.